# Voice and tone in the Brand Voice plugin

Tribe AI's Brand Voice plugin for Claude Cowork treats a brand's voice and its tone as two different things, and its `/brand-voice:enforce-voice` command instructs Claude to handle each in its own way.

| | Voice | Tone |
|---|---|---|
| Behavior | Constant | Flexes for context |
| Expressed as | "We Are / We Are Not" statements | Formality, energy, technical depth |
| What Claude is told to do | Apply the constants | Adjust to the context |

Voice constants are the part that stays fixed. Tone is the adjustable part, and the command names three dimensions along which it moves: how formal the writing is, how much energy it carries and how technically deep it goes.

This distinction comes second in a sequence that starts once brand guidelines have been loaded, when the command has Claude follow the instructions of the brand-voice-enforcement skill. The step before it is analysis. Claude examines the content request to establish what type of content is wanted, who the audience is, which key messages it must carry and what requirements apply.

Writing and checking come after. Claude generates the content while applying four kinds of guideline together, covering voice, tone, messaging and terminology. The output is then validated against the brand's do's and don'ts, so the command treats validation as a step of its own that follows generation.